Pattern 3 (REST API + Meeting SDK events) in the Zoom plugin's guide "Retrieve Meeting Details and Subscribe to Events" is recommended for four situations. The guide lists building a custom meeting UI with real-time updates, tracking participants inside a meeting, letting a user join a meeting from your web app, and updating UI state in real time, for example the active speaker or whether video is on or off. The Zoom plugin is partner-built and lives in anthropics/knowledge-work-plugins.